A retired teacher who practices Italian by speaking with Claude is deciding whether paying would change anything for him. The plan split for Claude's voice mode, stated in the beta update of July 23, 2026, settles it. On the Free plan, voice mode includes Claude Haiku, one connected tool (a linked service such as Gmail or Slack) and every available language. Italian is among those languages, so his practice sessions are already covered at no cost. Paid plans add two things in voice mode: the other models, Claude Opus and Claude Sonnet, and all of the user's connected tools. For voice mode, then, a paid plan matters to him if he wants to talk with Claude Opus or Claude Sonnet, or to use more than one connected tool.